**Multiple Compose files and a custom project name during an upgrade**

*Question:* Our self-hosted Claude Managed Agents stack has an additional Compose file for egress and a non-default project name. How do I set up my terminal before upgrading?

**Answer:** Two environment variables cover this. When the stack uses extra Compose files, `COMPOSE_FILE` has to list all of them. That includes the base `docker-compose.yml` and, if you have one, `docker-compose.override.yml`. For a base file plus an egress file, run:

```bash
export COMPOSE_FILE=docker-compose.yml:docker-compose.egress.yml
```

For the custom project name, export it as `COMPOSE_PROJECT_NAME`. Set both in the terminal where you run the Docker Compose commands for the upgrade, before you prepare the new release's files.